The backend of a museum membership site makes plain HTTP requests and uses no SDK. Its developer knows that one curator's stored login stopped renewing and wants a single request that explains why.

Claude Managed Agents (beta, header `managed-agents-2026-04-01`) has a REST endpoint for diagnosing a failed OAuth refresh on an `mcp_oauth` credential:

```
POST /v1/vaults/{vault_id}/credentials/{credential_id}/mcp_oauth_validate
```

Two identifiers go in the path. `vault_id` names the vault, the collection of credentials tied to one end user, and `credential_id` names the credential inside it, so the backend should keep both on hand. The method is `POST`.

The response is an object whose `type` is `vault_credential_validation`. It carries a top-level `status` of `valid`, `invalid` or `unknown`, an `mcp_probe` field with the failed MCP handshake step, and a `refresh` field with the outcome of the attempted refresh.